**Keeping exported logs and inspecting a device**

An IT team that sends session activity from Claude Desktop on third-party (3P) to its own collector might want the logs kept as files, or might want to see how the export of content to its `otlpEndpoint` stands on a particular device. Both are possible with the OpenTelemetry export: the team can store the logs in files, and it can check content capture on a device.